The prompt frame is the JSON object that Inference hooks (Claude Enterprise only) sends to your AI security server before inference starts. Its fields are `type`, `request_id`, `tenant_id`, `actor`, `source`, `messages`, `session_id`, `model`, and `metadata`. `messages` holds the conversation transcript up to the current model call. Three top-level fields are typed string or null: `tenant_id`, an opaque identifier for the organization; `session_id`, an opaque conversation identifier; and `model`, the public model identifier.